**Q: How do I get auto mode in `claude -p` and Agent SDK runs on Bedrock?**

Pass the permission mode explicitly. Auto mode is the Claude Code permission mode in which a classifier model reviews actions instead of prompting you. For `claude -p`, add the flag:

```bash
claude -p --permission-mode auto
```

In the Agent SDK, the spelling depends on the language. TypeScript takes `permissionMode: "auto"`, and Python takes `permission_mode="auto"`.

The same approach works on Amazon Bedrock, Google Cloud's Agent Platform, Microsoft Foundry, and signed-in Claude apps gateway sessions. The model must be Claude Opus 4.6 or later, Sonnet 4.6 or later, Haiku 5.5, or a Fable model. On these providers Opus 4.6 and Sonnet 4.6 require Claude Code v2.1.328 or later, and Haiku 5.5 requires v2.1.293 or later.